While reviewing code for a shared agent service, Hannah spots a gap. Conversation IDs appear in the request path, and nothing in the agent server checks whether the caller owns the conversation it names.

The Kubernetes tier of the Claude Cookbook recipe "Hosting your agent" closes that gap outside the Python Claude Agent SDK container. A gateway in front of the agent authenticates callers and forwards only the `session_id`s they own, supplying the auth that `server.py` leaves out. Every session is scoped to its tenant, meaning the caller that created it.

Hannah can check this with the quickstart's two demo tenants, alice and bob. A `POST /sessions/{id}/messages` to the gateway on port 8080 with `Authorization: Bearer <alice-token>` works for a session alice created. The same request carrying bob's token gets a 403.